The `/cold-start-interview` skill of litigation-legal, a plugin in Anthropic's claude-for-legal repository, treats a missing shared company profile as meaning it is the first plugin this user has set up. After the orientation and the fork between quick and full setup, it asks the company questions and writes the answers to the shared profile, following `references/company-profile-template.md` in the plugin root. It tells the user, "I've saved your company profile — the other legal plugins will read it and skip these questions." The plugin-specific questions follow.